**Reference: columns on every entity tab of the claude-for-manufacturing consolidated dataset**

The consolidated dataset is the workbook that the `data-consolidate` skill of the claude-for-manufacturing plugin emits. Under contract version 6, eight columns appear on every entity tab. Five are required, and three are marked "Degrades" and may be null.

| Column | Type | Behavior |
|---|---|---|
| `site` | string | Required |
| `source_system` | string | Required |
| `source_ref` | string | Required |
| `as_of` | timestamp with zone | Required |
| `join_status` | enum | Required |
| `mismatch_class` | integer or null | Degrades |
| `contradicted_by` | string or null | Degrades |
| `integrity_flags` | list or null | Degrades |

The `as_of` timestamp records when the originating system recorded the data, not when it was read.

Eight values are listed for `source_system`: `netsuite`, `infor_m3`, `cmms`, `mes_export`, `historian_export`, `qms_export`, `planning_export` and `manual`. The value `cmms` covers any CMMS connector, and `limble` is accepted from earlier versions.

A row's `mismatch_class` is a number from 1 to 8, with the classes defined in `skills/data-consolidate/reference/mismatch-classes.md`. A matched row leaves it null. `contradicted_by` is filled only on a class 6 row, where it names the source and record showing that the missing activity happened, for example `quality_ncrs.csv NCR-2026-0141`. Every other row leaves it null.

`integrity_flags` names the integrity checks that a row failed. The checks are set out in `skills/data-consolidate/reference/join-keys.md`, and the flags are `sign_convention`, `mixed_sign`, `end_before_start`, `duration_mismatch`, `ncr_part_differs`, `ncr_dated_before_wo`, `future_timestamp` and `units_conflict`. With no failures, the column is null.